**Sending an event to Datadog with just an API key**

Nearly all Datadog endpoints covered by the datadog-api skill in Anthropic's claude-tag-plugins repository need the `DD-APPLICATION-KEY` header, but posting an event needs only `DD-API-KEY`. The event carries a `title`, `text` and `tags`, an `alert_type` chosen from `info`, `warning`, `error` or `success`, and a `priority` of `normal` or `low`. It can also hold `aggregation_key`, `source_type_name` and `date_happened`, a time in Unix seconds. The call that accepts all this is `POST /api/v1/events`.